**Q: I've always `cd`'d back to the original project folder before resuming a Claude Code session by ID. That's required, right?**

It isn't. The `claude -p` call that starts a session and the `claude -p --resume` call that continues it can run from different directories. Given a session ID, Claude Code finds the session in any project on the same machine.

```bash
cd ~/project-a
session_id=$(claude -p "Start a review" --output-format json | jq -r '.session_id')

cd ~/project-b
claude -p "Continue that review" --resume "$session_id"
```

The second command, run from `~/project-b`, continues the conversation that began in `~/project-a`. The `-p` flag runs Claude Code non-interactively, and the ID comes from the `session_id` field of the JSON output. The lookup covers projects on this machine, so run both commands on the same one.